A Zoom user may be unable to authorize an app until an administrator has approved it first. This applies only to some accounts, and the user's way forward is to ask their admin for approval. Apps that work at the account level and carry admin scopes also need appropriate role permissions. The zoom-oauth skill, a reference on Zoom authentication in the partner-built Zoom plugin of anthropics/knowledge-work-plugins, describes this as the pre-approval flow, handled by a Zoom Marketplace admin.